**Q: My Claude skill handled every typical request I tried. That's enough testing before I deploy it, isn't it?**

Typical requests cover only one of three scenarios. Anthropic's guide to creating Skills (custom instructions written in a SKILL.md file) recommends testing before deployment with a matrix of:

- **Normal operations:** typical requests the skill should handle perfectly, such as "analyze Microsoft's latest earnings" for a financial analysis skill.
- **Edge cases:** incomplete or unusual inputs, where the skill should either produce degraded but useful output or explain what is needed to proceed.
- **Out-of-scope requests:** tasks that seem related but shouldn't trigger the skill. An NDA review skill should stay dormant for "review this employment agreement" or "analyze this lease," leaving other skills or Claude's general capabilities to handle them.